To keep remote participant tiles current in an Android app built on the Zoom Video SDK, updates should be triggered by participant events and media events rather than taken from static snapshots. If the tiles still do not change, or never did, event listener registration order needs validating as well. This advice comes from the partner-built Zoom plugin for Claude, kept in the `anthropics/knowledge-work-plugins` GitHub repository, where the Android common-issues guide lists it under "Remote tiles not updating".